The Specification Enhancement Proposal (SEP) process is the way the Model Context Protocol (MCP) project manages protocol changes. According to SEP-932, created on 2025-07-08, the process ensures four things: every protocol change undergoes thorough review, community input is collected systematically, design decisions are documented for posterity, and implementation precedes finalization. SEP-932 is preserved as a historical record of the accepted design, so it does not reflect subsequent changes.